**Questions and answers: market data and research for financial agents built on Claude**

*How does an agent get market data in Anthropic's Financial Analysis Solution?*

The Financial Analysis Solution (FAS), Anthropic's foundation for building financial services agents, has direct connections to FactSet, S&P Capital IQ and other data sets. Agents use them to access real-time market data, corporate fundamentals and historical analytics, without custom API development.

*Does FAS offer ready-made patterns for research?*

Yes. Its Agentic Research Workflows are pre-configured for equity research, credit analysis and portfolio optimization. They bring together web search, document analysis and quantitative modeling.

*Where else does FactSet appear in Anthropic's financial services guide to building autonomous AI agents?*

It appears in the guide's example of a private equity due diligence workflow built with Model Context Protocol (MCP), Anthropic's open framework for connecting agents to external tools, applications and data sources. In that example, a Market Analysis Agent connects to a FactSet MCP server to gather sector trends and comparable transactions.

*What do the other agents in that example do?*

There are three more. Valuation models are built by a Financial Modeling Agent, which accesses internal data warehouses through enterprise MCP servers. Potential issues are identified by a Risk Assessment Agent, which queries compliance databases and regulatory feeds. Investment committee materials are generated by a Synthesis Agent, which aggregates insights from all the specialists.